The proposal-builder skill in Anthropic's Small Business plugin holds that RFPs (requests for proposals), RFQs (requests for quotation) and solicitations are compliance documents before they are pricing documents: "A perfect price on a non-compliant response loses." Claude is told to extract in this order:

1. Submission mechanics: deadline, format, page limits, delivery method
2. Mandatory qualifications: licenses, bonding, insurance limits, certifications, past-performance minimums
3. The actual scope of work
4. Evaluation criteria and their weights
5. Terms that carry cost: liquidated damages, retainage, payment timing, warranty length, prevailing wage